Parameter controls are a required feature of the HTML artifact in the algorithmic-art skill from Anthropic's anthropics/skills repository. The skill asks Claude for sliders for numeric parameters such as particle count, noise scale and speed, and for color pickers for palette colors. Changes to a parameter must update the art in real time, and a Reset button must restore the defaults. A further requirement says that all parameters must have UI controls.